**Q: Our team lives in Slack and Asana. How would an agent built on Claude Managed Agents get its results into those?**

It connects to them through MCP servers. MCP is the building block of Claude Managed Agents that provides connections to services like Slack and Asana. Consider a recurring research agent that tracks prices and plan changes across the SaaS tools your company pays for. After it has run its analysis and written an executive summary, it posts a link to the report in Slack and creates a review task in Asana. Both of those actions go through MCP servers as part of the same run.